**Someone told me to click the trash icon next to a plugin in `/plugins` to remove it, but my Claude Code panel in VS Code has no trash icon. No gear icon either.**

The gear and trash icons belong to the design you get with the **New Look** setting off. New Look (`claudeCode.newLook`) is the Claude Code VS Code extension setting that changes the design of the chat panel and the sessions list, and it also affects the controls on a plugin's row in `/plugins`.

With New Look on, both tasks sit under **More actions** on the plugin's row: **More actions > Configure options** configures the plugin, and **More actions > Uninstall** removes it. With New Look off, the gear icon configures a plugin and the trash icon uninstalls it.